The Stripe MCP server, where MCP stands for Model Context Protocol, has four tools whose names carry the prefix `stripe_api_`. They are among the 11 tools shown for the Stripe connector in the Claude marketplace, a set that AI agents can use to interact with the Stripe API and search Stripe's knowledge base. The four names are:

```
stripe_api_search
stripe_api_details
stripe_api_read
stripe_api_write
```